**Which admin controls do I get if I reach Claude through my Google Cloud project?**

*We subscribed to Claude Models on Google Cloud (Anthropic managed) in Marketplace. I'm the person who will administer it. Can I still use workspaces and cap spending, or is that missing here?*

Both are available. Claude Models on Google Cloud (Anthropic managed) is the Claude API run by Anthropic and reached through your Google Cloud project, and it supports these administration features:

- **Workspaces**, which you can manage in the Claude Console and through the Admin API
- **User profiles** for end-customer attribution
- **The Rate Limits API**, for reading your limits from code
- **Spend limits** at the organization level and at the workspace level, in the Claude Console

Note that the Rate Limits API is supported for reading limits, and that spend limits are a Claude Console feature.